**Do allowlists still apply to a manually pinned list?**

Yes. When a developer supplies a Model Context Protocol (MCP) server's tools to the MCP connector directly, the toolset consists of exactly those entries, and its set-wide `default_config` and per-tool `configs` settings are applied to them. The API does not ask the server for tools, so no `mcp_tool_listing` block for that server appears in the Messages API response. To get this behavior, send the `mcp-client-2026-09-15` or `mcp-client-2026-11-21` beta header, take the `tools` from an earlier `mcp_tool_listing` block, and place them in the `tools` field of that server's `mcp_toolset`.